**Environment, code, or both**

Whether Claude API settings belong in the process environment or in source code is left to the developer by the Anthropic C# SDK. The environment route uses three variables, `ANTHROPIC_BASE_URL`, `ANTHROPIC_AUTH_TOKEN` and `ANTHROPIC_API_KEY`. The code route assigns properties by hand, and a combination of both routes also works.

```csharp
using Anthropic;

// Reads the environment variables
AnthropicClient fromEnvironment = new();

// Sets a property manually
AnthropicClient fromCode = new() { ApiKey = "my-anthropic-api-key" };
```

In every case the type being configured is `AnthropicClient`.